The FreshBooks connector for Claude is read-only. That means it answers questions about a business but does not make changes on the user's behalf. According to its Claude marketplace listing, the financial data "stays exactly where it is", and Claude's role is to help the user make sense of that data faster. A user can ask about the business's numbers, but the connector will not alter them.